**Who sends which beta header in Terraform**

Beta headers fall into two groups when the Anthropic Terraform provider manages a type that calls a beta API, meaning one with `beta_` in its name. A header that all calls to the API require goes out automatically. A header outside that group, like one needed by just a single argument you want to set, is sent when you name it in the configuration. The place to name it is `betas`, an argument that's available only on the types that define it.